**4D AI Fluency Framework**

The 4D AI Fluency Framework was developed by Professors Rick Dakan and Joseph Feller in collaboration with Anthropic. It helps define 24 specific behaviors that Anthropic takes to exemplify safe and effective human-AI collaboration. Anthropic used the framework to quantify AI fluency in the AI Fluency Index, its February 2026 Education Report on how people collaborate with Claude in Claude.ai conversations.